**The Claude Console shows my new MCP tunnel, so I figured it was live. Nothing reaches my servers, though. Did I skip something?**

Creating the tunnel in the Console doesn't connect anything. Traffic flows only after the tunnel stack is running inside your network and has dialed in with the tunnel token. A CA certificate must also be registered on the tunnel.

There are two ways to deploy the stack. Docker Compose runs it on a single host, and Helm runs it on a Kubernetes cluster. Either one supports both credential flows: programmatic access, where the stack fetches the token and registers a CA certificate automatically, and manual, where you handle those yourself. MCP tunnels on Claude Platform are in research preview.